**The `BetaIPAllowlist` object**

`BetaIPAllowlist` represents an organization's IP allowlist, and it is what a successful call to the Claude API's beta Replace IP Allowlist endpoint (`POST /v1/organizations/ip_allowlist`) returns. An example 200 response has four top-level fields: `enforcement`, `ip_ranges`, `ip_ranges_version` and `type`.

```json
{
  "enforcement": {
    "admin_access": {
      "type": "any_address"
    },
    "type": "enabled"
  },
  "ip_ranges": [
    "192.0.2.0/24",
    "2001:db8::/48"
  ],
  "ip_ranges_version": "308c1d686d21b8f5ba8ad995ce27a5c68ffb2278b0979e6446406b4fdb02a5ae",
  "type": "ip_allowlist"
}
```